# How a proxy refusal blocks artifact content in Claude Code

Claude Code can send its traffic through a proxy named in `HTTPS_PROXY` or a related proxy variable. When Claude reads an artifact, the content comes from hosts matching `*.frame.claudeusercontent.com`. With a proxy configured, Claude Code begins by sending the proxy a `CONNECT` request, which asks the proxy to open a tunnel to that host.

If the proxy declines, the read stops there and Claude Code prints a message such as one of these:

```text
artifact content fetch failed (proxy refused the connection: HTTP 407)
artifact content fetch failed (proxy refused the connection: HTTP 403)
the proxy refused the connection to the artifact's content host (HTTP 502)
```

The number in parentheses is easy to misread. It is the proxy's reply to the `CONNECT`, and it says nothing about the artifact host, which received no traffic and sent no answer. Each status therefore describes a condition at the proxy.

`HTTP 407` means that the proxy demands credentials and did not receive them. Adding the credentials to the proxy URL, which is basic authentication, resolves it.

`HTTP 403` means that the proxy will not tunnel to `*.frame.claudeusercontent.com`. The person or team that operates the proxy has to allow that host.

A different status, `HTTP 502` for example, means that the proxy left the tunnel unopened for a reason of its own. Failing to reach the host is one such reason. The proxy's logs are the place to look that status up.

These messages date from v2.1.238. Earlier versions of Claude Code reported a refused tunnel as a generic network error.